**SEP-2352: issuer-bound client credentials in MCP**

SEP-2352 is the clarification, included in the 2026-07-28 revision of the Model Context Protocol (MCP) specification, that client credentials are bound to the authorization server that issued them. It placed three obligations on MCP clients. They MUST key persisted credentials by the issuer identifier, they MUST NOT reuse those credentials with a different authorization server, and they MUST re-register when the authorization server changes.